Filing a trademark application is treated as work for an attorney, while a first-pass triage only informs the decision about whether to file. A user proposing a mark such as APEXLEAF for an outdoor apparel line would get a triage memo, and no application would be submitted. This division of labor is set by the `clearance` skill in the ip-legal plugin, part of Anthropic's claude-for-legal repository, which lists filing among the things it does not do.